Lose one particular file and an encrypted database backup of self-hosted Claude Managed Agents can no longer be restored. That file is the private half of the `age` backup key, `cma-backup.agekey`, and it belongs in a different place from the backups themselves. The public half has the opposite placement rule. The backup command reads it from whichever directory you're working in, so leave `cma-backup.agepub` in the current directory while you take the pre-upgrade dump.